A Python command-line tool turns git commits into release notes using the Claude API. Users report cryptic crashes from several causes: a mistyped model name, too many runs at once, or no Wi-Fi on a train.

The Python SDK's exception classes cover these causes in a four-clause chain around `client.messages.create(...)`:

```python
try:
    msg = client.messages.create(...)
except anthropic.NotFoundError as e:
    ...
except anthropic.RateLimitError as e:
    ...
except anthropic.APIStatusError as e:
    print(e.status_code, e.message)
except anthropic.APIConnectionError as e:
    ...
```

`NotFoundError` is a 404, such as a bad model ID. `RateLimitError` is a 429, where the tool backs off and retries. Any other non-2xx response reaches `APIStatusError`, which exposes `e.status_code` and `e.message` for a readable report. The last clause, `APIConnectionError`, handles a network failure that happens before any response arrives.